**Q: A teammate told me a 403 on reading flagged messages always has the same fix everywhere. We use Claude Models on Google Cloud (Anthropic managed). True?**

No, the fix for a 403 on a Safety Cases API message read (a request to read a flagged message) depends on your platform.

On Claude Models on Google Cloud (Anthropic managed), and likewise on Claude Platform on AWS, review your setup against the Safety Cases API's access instructions, "Get access". Check every step, not only the one you suspect.

Your teammate may be thinking of Claude Platform, where the 403 fix involves an access token for flagged messages with the `flagged_messages:read` scope.